Model-check entries come from the Claude API check that decides whether the current model can read a replayed `thinking` block at all, which matters when a conversation switches models midway. In an eval of preserved thinking, on models such as Claude Fable 5.2, they get their own count, apart from `prefix_binding_mismatch` entries, which concern changes to the conversation before a block. The zero-mismatch target for Arm 3, the fixed-harness run of the three-arm protocol, does not include them.